These Claude Design editor shortcuts are given for Mac; on Windows, use Ctrl in place of Cmd.

- Cmd+C and Cmd+V copy and paste.
- Cmd+X cuts a layer.
- Cmd+G groups layers, and Cmd+Shift+G ungroups them.
- Shift+H flips horizontally, and Shift+V flips vertically.
- Cmd+A selects all.
- Cmd+Plus zooms in, Cmd+Minus zooms out, and Cmd+0 fits to the window.
- Shift+G shows or hides layout guides.

The three shortcuts that use only Shift and a letter are identical on both platforms.